**Two RAINN projects built with Claude Code, compared**

William Bondurant, CTO of RAINN (the Rape, Abuse & Incest National Network), described two engineering projects in a customer Q&A with Anthropic. RAINN runs on AWS and reaches Claude Code through Amazon Bedrock.

| | Signal Messenger integration | University deployment |
|---|---|---|
| Channels | Signal | WhatsApp, text and phone |
| Purpose | Encrypted, anonymous access to RAINN's services | Support for a university expanding services for students affected by sexual violence on campus |
| Time | Roughly 30 days | Within one week |
| Bondurant's claim | RAINN is one of the first crisis hotlines that people can reach directly over Signal | The velocity was not something he could have delivered otherwise |

The university project had a scheduling problem. Its timing shifted, and the institution was unsure exactly when it would be ready. Bondurant said that is normally a difficulty, because development timelines don't bend to moving deadlines. When the university gave the go-ahead, RAINN's principal engineers tasked Claude Code with building the connectors, which let RAINN move on the university's schedule.

For integrations such as Signal, Bondurant described a method in which engineers spin up a "council of agents" to write code, working from a clear spec and reviewing all of it before release.

His baseline for comparison was months: a messaging integration like Signal used to take months of engineering work, he said, and RAINN's small team can now stand one up in a fraction of that time. He tied the saving to the mission, saying that funding not spent on building a channel by hand can go to RAINN's victim services.